**First time deploying an MCP tunnel with Docker Compose. What does a working proxy config look like, and how does the container find it?**

For MCP tunnels on Claude Platform (research preview), the proxy that routes traffic to your MCP servers reads `config/mcp-proxy.yaml`. This command writes the reference version, filling in your exported `TUNNEL_DOMAIN`:

```bash
cat > config/mcp-proxy.yaml <<EOF
listen_addr: ":8080"
log_level: info
tunnel_domain: ${TUNNEL_DOMAIN}
tls:
  cert_file: /data/tls.crt
  key_file: /data/tls.key
routes:
  echo: http://hello-mcp:9000
EOF
```

That is the manual-install form. The programmatic-access install also includes `shutdown_timeout: 30s`. The `echo` route targets the sample MCP server.

The `mcp-proxy` service gets the file through a read-only mount, and a second read-only mount supplies the certificate and key:

```yaml
volumes:
  - ./config/mcp-proxy.yaml:/etc/mcp-gateway/config.yaml:ro
  - ./data:/data:ro
```